**Is Claude Managed Agents still gated behind a header? A coworker says that's optional if you skip the fancy features.**

Your coworker is mistaken. Claude Managed Agents is in beta and requires the `managed-agents-2026-04-01` beta header. The confusion is understandable, because people who use an Anthropic SDK may never type it. The SDK sets the header automatically on every call in these four groups:

```text
client.beta.agents.*
client.beta.environments.*
client.beta.sessions.*
client.beta.vaults.*
```

Code that works with agents, environments, sessions or vaults through those SDK methods therefore sends the header without any extra line from you. The requirement itself still stands, so a request built outside the SDK, such as one written with cURL, has to carry `managed-agents-2026-04-01` too.